# What matter-workspace handles and what it leaves to others

Anthropic's claude-for-legal product-legal plugin describes its matter-workspace skill as a "thin file-management layer" that keeps one client engagement, or matter, separate from another. The skill states four limits on itself, and each pairs with a narrower job that it does perform.

| Topic | What the skill does | What it does not do |
|---|---|---|
| Conflicts | Captures at intake what the user declares | Run a conflicts check, which is the practitioner's or firm's job |
| Retention | Archives a matter on closing, without deleting it | Enforce retention; retention policy is out of scope |
| Outputs | Tells the substantive skill which folder is active | Auto-route outputs or say what goes in the folder; the substantive skill decides where to write |
| Cross-matter access | Reads the `Cross-matter context:` flag and obeys it | Decide whether cross-matter access is appropriate |

The active folder is determined by the `Active matter:` line in the practice-level CLAUDE.md. A user can detach from every matter with this command:

```
/product-legal:matter-workspace none
```

The skill then has Claude set the line to `none — practice-level context only` and confirm with the user.

The `Cross-matter context:` flag lives in that same CLAUDE.md, and turning it `on` does not open all folders automatically. A skill may read across matter folders only when the user explicitly asks, for instance by requesting a comparison of liability-cap positions across the last five vendor matters. Loading only the active matter stays the default until the user asks for a cross-matter view.